Stopping the Claude API from sending OpenTelemetry spans to an endpoint takes effect within about a minute, whether the destination is disabled or deleted. In the Claude Console, **Disable** (or **Enable**, to turn it back on) is a direct click, while **Delete** sits in the **More actions** menu. Edits to settings are applied with **Save**. All of these controls are on the destination's own page, reached from the OpenTelemetry settings page with the **Workspace** filter on **All**.